The night before shipping an update, a solo developer wonders whether the method names he copied from an older example still match the Zoom library version bundled with his Linux app.

That doubt is reasonable. The Zoom plugin's "Meeting SDK Linux 5-Minute Preflight Runbook", found in Anthropic's `knowledge-work-plugins` GitHub repository, warns that "SDK/API names can drift by version" and says to validate current names against the docs or raw docs before release.

The runbook lists where to check. The official docs are at https://developers.zoom.us/docs/meeting-sdk/linux/ and https://marketplacefront.zoom.us/sdk/meeting/linux/. The raw docs in the repo are at `raw-docs/developers.zoom.us/docs/meeting-sdk/linux/` and `raw-docs/marketplacefront.zoom.us/sdk/meeting-sdk/linux/`. Before he releases, he should compare each SDK and API name in his code with those references.